Usage, developer satisfaction and impact are the three dimensions that, according to Anthropic, contain the Claude Code metrics platform engineers most want to measure. They belong to the step of connecting usage to return on investment, which Anthropic calls the prove lever. That lever is the third part of the control, track, prove framework for Claude Code on Google Cloud; the other two handle governing and apportioning usage and costs (control) and making the spend visible (track).